An agent connected to a Slack workspace may be asked to track down a conversation, a file, a message or a person. It may also need background before it can answer a question about what's happening in Slack. Both situations call for advice on searching Slack effectively for messages, files, channels and people. The partner-built Slack plugin in the anthropics/knowledge-work-plugins repository on GitHub supplies that advice in a skill named slack-search.